A developer of an event ticketing site has wrapped a Claude support chatbot in an HTTP service. To show partial answers, the browser asks the server again and again whether more text is ready, and the chat feels jerky.

Server-Sent Events (SSE) suit this job. SSE lets responses stream in real time from the server to the client, which gives a smooth, interactive experience when working with LLMs such as Claude. It is one of the characteristics that the HTTP service around a Claude support chatbot could have, whether the wrapper is built with Flask, FastAPI or something similar.

To stream a reply, the developer uses the Anthropic Streaming API and passes the text to the browser over SSE. The front end then handles the incoming chunks and displays each as it arrives, so ticket buyers see the answer forming.